A climbing gym's coaching app has an admin screen with one row per model call. Its developer wants to label the row for the backup model that replied, and she had assumed both rows would share an input count.

Server-side fallback, which retries a refused request on another model, gives each attempt its own entry in `usage.iterations`. In this example `claude-fable-5` declined, and `FALLBACK_MODEL_ID` stands for the model that answered:

```json
"iterations": [
  {
    "type": "message",
    "model": "claude-fable-5",
    "input_tokens": 535,
    "output_tokens": 0,
    "cache_read_input_tokens": 0,
    "cache_creation_input_tokens": 0
  },
  {
    "type": "fallback_message",
    "model": "FALLBACK_MODEL_ID",
    "input_tokens": 412,
    "output_tokens": 264,
    "cache_read_input_tokens": 0,
    "cache_creation_input_tokens": 0
  }
]
```

The declined first attempt has type `message`, and the answering fallback has type `fallback_message`. Their inputs differ, 535 against 412, and each carries separate cache read and cache creation counts. The feature is in beta (header `server-side-fallback-2026-07-01`) on the Claude API and Claude Models on Google Cloud (Anthropic managed).